Before shipping a sheet-music catalog tool to orchestras, its developer wants to be sure that reading PDFs isn't an experimental feature on the clouds those customers use.

It isn't. PDF support for Claude is marked stable on each of the seven platforms that list it:

- Claude API
- Amazon Bedrock
- Amazon Bedrock (bedrock-runtime)
- Claude Platform on AWS
- Claude Models on Google Cloud (Anthropic managed)
- Claude Models on Google Cloud (Google managed)
- Microsoft Foundry

Stable status still leaves differences in how a file can be delivered. The two Bedrock entries and the Google-managed Google Cloud offering take base64-encoded PDFs only. On Microsoft Foundry, a `file_id` source (a reference to a file uploaded with the Files API) works only with a Hosted on Anthropic deployment. The tool should select its delivery method per customer platform.